Two screenshots from the same eval of a Claude app can end up treated differently in the report: one embedded in the page, the other reachable only through a download link. Size explains it. Attachments below roughly 2 MB get inlined into `report.html`, and those above it remain links. This rule belongs to the claude-api skill's full report viewer, `build-report.mjs`; reports from the lite builder render no attachments at any size.